A yoga studio manager has an approved calendar mixing Facebook posts with member emails, and she wants to choose each post's look herself rather than receive a finished pile.

Stage 3 of the canva-creator skill, from Anthropic's small-business plugin, works that way. Before any Canva API call, Claude re-reads the calendar and drops every row whose `Path` is not `Canva (social)`, so the emails never enter design generation. It then handles one calendar row at a time, producing 3 candidate designs per row, or whichever number she chose at pre-flight, the checks before Stage 1 (1, 2 or 3).

Each row follows the same loop:

```
generate candidates → verify → export → visually check → retry failures
→ present → wait for owner pick → next row
```

The next row starts only after she has picked a design for the current one.